Halfway through linking a note-taking service to Claude, graduate student Ilse is stopped by a question: **How do you want to sign in?** She already has an account with the service under her university email address and isn't sure which button keeps her existing notes in reach.

Claude may ask this while adding a connector, which links Claude to an outside app or service. There are two choices. **Continue with Claude** signs the user up, or signs them back in, with their Claude account. **Use a different login** is for any other login. Because Ilse's account uses her university login, she selects **Use a different login**. Her labmate, who has never used the service and wants to sign up with his Claude account, would select **Continue with Claude**.